Priya leads engineering for a travel-booking assistant that puts a router in front of five specialist subagents. She suspects one agent would do the job with less overhead, but she has no number that could prove or disprove it.

Anthropic's single-agent-loop-kit repository, a starter kit for moving a multi-agent system toward one agent loop, begins its skill with Step 1, Baseline. The step gets a score for the system as it is today, "so every later change has something to beat." The skill tells Claude to reuse the team's existing evals first and to build only what is missing. For a team with no evals, what is missing can be all of it. Priya's current design therefore gets scored before any subagent is merged or folded, and each later change is compared with that score on the same eval.